**Confusing one: a skill under `services/billing/.claude/skills` isn't announced when my Claude Managed Agents session starts, yet it turned up later while the agent worked on billing code. Is discovery flaky?**

What you saw is expected. The scan at session start covers only the root `.claude/skills` directory of a repository mounted with the `github_repository` resource on a cloud sandbox. A `.claude/skills` directory inside a package subdirectory, like yours, isn't discoverable by that scan. Its skills can still surface when the agent reads files under that subtree, which explains the late appearance. For the skill to be discovered at the start, move it to `.claude/skills/<skill-name>/` at the repository root. Don't relocate it to a plain `skills/` folder, because a `skills/` directory outside `.claude` isn't discoverable either.